The docx skill in the resume-generator demo (anthropics/claude-agent-sdk-demos) includes a note about timing in its tracked changes workflow. Claude should always grep `word/document.xml`, the XML file holding a Word document's main contents, immediately before writing an editing script. The grep supplies current line numbers and confirms the text content. The skill explains the rule in one sentence: "Line numbers change after each script run."